**What fires the alerts that Claude Tag investigates**

When a metric crosses a threshold and a tool like Datadog or PagerDuty automatically raises an alert, the automated check responsible is called a monitor. That is the meaning the word carries when Claude Tag is used to watch monitors and alerts in Slack. An on-call team can ask `@Claude` to investigate the alert a monitor fired, or to check the dashboards in the connected monitoring tool.